No API key and no linking step: that is how profile creation works on one of Claude's Google Cloud offerings, if the user profiles are made in your own organization there. You sign the calls in with Google Cloud credentials and send them through either the newest release of the platform's SDK client or the organization-level base URL. Each profile then yields an ID for attributing requests to an end customer. The offering is Claude Models on Google Cloud (Anthropic managed). Profiles created by another organization fall outside the no-link case.